# When turning async calls into ordinary calls is the fix

Several 400 errors for async tools in the Claude Messages API share a remedy: give each async call one final result. End each running call, replace its first result with a final result that holds the output to keep, and remove its late results (those after the first). Drop any emptied `user` message, and add one if `messages` then end with Claude's response. The scope differs by error.

| Error | What to convert | Wait tool |
|---|---|---|
| `does not support async tools` | The async calls, if you keep the model | Remove from `tools` |
| `not available for HIPAA-configured organizations` | The async calls | Remove from `tools` |
| ``a `tool_result` that holds a `tool_reference` block`` | The one call whose blocks Claude needs | Keep |

The first error can also be solved by picking a model that supports async tools. The second arises because organizations with HIPAA readiness enabled can't use the feature.

For the third, on a progress update or a call-ending late result, deleting the blocks is simpler, but Claude never receives them. An emptied progress update is dropped, and no request goes out if its `user` message is empty. An emptied ending result gets short text about how the call ended. Conversion preserves the blocks as the sole content of one final result.

Compaction is a fourth case. Setting `compaction` with a running or late result in `messages` returns `` `compaction` cannot be used with a running or late `tool_result` ``, even once all calls have ended. Omit the parameter and use compaction at a token threshold, a `context_management` edit. If `messages` hold a `compaction` block from compaction on demand, that edit is rejected, and converting the calls restores use of the parameter.